**Q: How is the sources appendix laid out in the S&P Global earnings preview report?**

The HTML report template for the earnings-preview-beta skill, part of the S&P Global partner-built plugin in the anthropics/financial-services repository, ends with an appendix titled "Appendix: Data Sources & Calculations." It is a single table with four columns (Ref, Fact, Value, and Source & Derivation), and its rows are divided under six group headings in this order: Quarterly Financials, Valuation, Transcript Claims, Estimates & Consensus, News & Analyst Commentary, and Stock Performance. Each heading is a full-width row:

```html
<tr><td colspan="4" class="appendix-group">Transcript Claims</td></tr>
```

Claims in the body of the report link down to their numbered entries in this table.